**Q:** Before I try the dsar-response skill from claude-for-legal, what will I still have to do myself?

**A:** The dsar-response skill in Anthropic's privacy-legal plugin names three things it does not do when handling a Data Subject Access Request (DSAR). It does not query systems directly: it walks through the checklist of systems, while a human or a connected tool runs the actual queries. It does not make exemption calls on close cases, meaning borderline decisions about whether data can be withheld or retained; it flags those for a lawyer. It also does not send the response. The skill produces a draft, and a human reviews it and sends it.